**Planning employment in a new country**

Planning an international expansion into a new country begins with `/employment-legal:expansion-kickoff [country]`, and a tracker already in progress is brought up to date with `/employment-legal:expansion-update [country]`. Detailed frameworks and templates live in separate reference skills, loaded by the per-mode skills when required: `international-expansion` and, for investigation work, `internal-investigation`. All of them ship in Anthropic's Employment Counsel Plugin, `employment-legal`, in the GitHub repository anthropics/claude-for-legal.